Organization setup for offering Enterprise Frontier Safeguards (EFS) to customers on Claude Platform is a one-time job. It has three broad parts: the company accepts the EFS terms, connects its storage bucket, and creates the workspaces that will carry its customers' traffic. Several settings along the way can't be undone, so the steps have to be taken in their given order. This procedure doesn't apply to Amazon Bedrock, where offering EFS follows a separate procedure of its own.